Three AWS routes, two Google Cloud routes, Microsoft Foundry, and the Claude API all serve one low-latency model. The AWS options are Amazon Bedrock, Amazon Bedrock (bedrock-runtime), and Claude Platform on AWS. The Google options are Claude Models on Google Cloud (Google managed) and Claude Models on Google Cloud (Anthropic managed). The model offered on all seven is Claude Haiku 5.5. Most of them identify it as `claude-haiku-5-5`, but Amazon Bedrock uses `anthropic.claude-haiku-5-5` and bedrock-runtime uses `global.anthropic.claude-haiku-5-5`.